To display the amount of thinking that Claude has done while a response is still streaming, an app can read an estimated token count from the Claude API. The count, a beta feature, appears as `estimated_tokens` inside `thinking_delta` events once the request carries the `thinking-token-count-2026-05-13` beta header. With `display: "summarized"`, only Claude Opus 5.6 and Claude Sonnet 5.6 provide it. Other models need a different `display` value.